Copying data by hand, again and again, from a browser tab into Claude Code means the information lives in a system Claude cannot see. The same gap appears when Claude needs to act outside the project, for example by posting a Slack message, running a database query, or driving a browser. Claude Code reaches such external services and tools through MCP, with the system in question connected as an MCP server.